Eighteen milestones run from a signed engagement letter to close. After the letter come the Confidential Information Memorandum (CIM) or teaser drafted, buyer list approved, teaser distributed, non-disclosure agreement (NDA) execution and CIM distributed. Next are the indication of interest (IOI) deadline, IOIs received and reviewed, shortlist selected, management meetings and data room opened. The last seven are final bid deadline, bids received and reviewed, exclusivity granted, confirmatory diligence, purchase agreement signed, regulatory approval and close. Anthropic's investment-banking plugin (anthropics/financial-services) tracks this list per deal in its deal-tracker skill.